**Getting a generated spreadsheet or deck out of the container**

After an Agent Skill runs on the Claude Messages API, the `.xlsx`, `.pptx` or other file it created sits in the container where the code executed. What the application receives in the response is one file ID per generated file. Retrieval is a second call that takes this ID. Over HTTP it is:

```
GET /v1/files/{id}/content
```

Python SDK code calls `client.files.download(file_id)` for the same result. Both forms belong to the Files API.